Talk to your Anthropic account team first, and hold off on part 1 of setup (the Google Cloud organization policy check), whenever the Claude Console won't let you choose **Google Cloud Storage** for a customer-owned bucket. On Claude Platform, that choice sits under **Connect storage**, on the Data retention page with **Organization** selected at the top. Access to the beta feature behind it shows on a different page: Programs lists Enterprise Frontier Safeguards with a **Configure** button if your organization has it.